**Our finance dashboard needs a breakdown of Claude API input spend. Which response fields split cached tokens from uncached ones?**

Read the `usage` object that comes back with each response. It sorts prompt tokens into three counts, each billed differently:

- `cache_creation_input_tokens` counts tokens written to the prompt cache during this request. They carry the write premium of about 1.25×.
- `cache_read_input_tokens` counts tokens served from the cache during this request. They are billed at a reduced cache-read price, which differs by model.
- `input_tokens` counts tokens that were not cached and were processed at full price.

Give each count its own column on the dashboard, and look up the read price for the specific model instead of applying one rate across all models.